**Allow direct messages (Claude Tag)**

**Allow direct messages** is a setting for Claude Tag, which runs `@Claude` in Slack. Turning it off stops one-to-one direct messages from members who have connected a Claude account. To reach it, go to `claude.ai/admin-settings/claude-tag` and click **Edit** on the **Direct messages** row. On the Team plan it complements **Respond in channels**, which turns Claude off in channels but leaves these direct messages working. Direct messages from members who haven't connected an account are covered by separate guidance.